The `**Minutes template:**` block sits in `## Board & Secretary` in the config of Anthropic's claude-for-legal corporate-legal plugin. Claude builds it during the cold-start interview from seed minutes, the prior minutes a user uploads. The skill has Claude extract overall structure and section order, header format, attendance recording format, and discussion depth (long-form narrative, action minutes or hybrid). It also extracts the exact resolution language, such as "RESOLVED, THAT" or "BE IT RESOLVED", the exhibit referencing convention, the signature block format, and any standard recitals or boilerplate that appear in every set.